Policy-aware extraction is one of the implementation hints in the Intake & Assessment subskill of the Prior Authorization Review skill, found in Anthropic's anthropics/healthcare GitHub repository. It means that when Claude extracts clinical data from a prior authorization request, it focuses on what the criteria of the coverage policy need. The subskill searches for applicable coverage policies, extracts clinical data and maps that data to policy criteria, and this hint directs where the extraction effort goes.